**Q: I read `guest_reported: true` on a Claude Desktop EDR install event as "the VM sent this answer". Correct? And why is `duration_ms` missing on some failures?**

Not quite. On EDR (endpoint detection and response) install events, `guest_reported` is `false` only for the failure kinds `switched_off` and `refused_host`, which Claude Desktop or its Windows VM service decides. It is `true` for every other result, including `unknown` when Claude's virtual machine never answered, so `true` doesn't guarantee a reply from the VM. As for `duration_ms`, it gives the run's length in milliseconds and can appear on both completed and failed events, but a failed event has it only for `script_failed` and `unknown`. It is absent for `switched_off`, `refused_host` and `refused_guest`.